A manufacturing systems analyst is reviewing a saved shop map and needs a checklist of what must appear above the list of machines. The floor layout contract in Anthropic's claude-for-manufacturing plugin requires seven header lines in each `### Floor layout - <site>` section: `Layout version`, `Contract version`, `Drawing`, `Aspect`, `Read`, `Zones` and `Confirmed by`. They cover versioning, where the drawing came from, its proportions, how well it was read, its areas and who confirmed it. The contract's worked example shows all seven:

```
- **Layout version:** 1
- **Contract version:** 2
- **Drawing:** fairview-floor-plan.png, sha256 18c963f688f7, received 2026-11-10, 7 machines read, 1 unlabeled shape, legend used no
- **Aspect:** 1.60
- **Read:** clean
- **Zones:** Cell A (0.03,0.06,0.44,0.40); Cell B (0.53,0.06,0.44,0.40); Cell C (0.03,0.54,0.44,0.40); Cell D (0.53,0.54,0.44,0.40)
- **Confirmed by:** plant manager, 2026-11-10
```

The pipe table of machine rows follows these lines.